**`output_format`: one keyword, two outcomes on 1.x**

`output_format` survives in the `anthropic` Python SDK 1.x in a single form: on a helper method, given a model class, as in `output_format=Model`. That call needs no edit. When the keyword carries a raw dict, the code breaks, and the dict moves under the `"format"` key of `output_config`. The rewrite applies to every Claude API call in the project, helper methods included.

```python
# fmt is a raw dict
output_format=fmt               # 0.x
output_config={"format": fmt}   # 1.x

output_format=Model             # helper form, unchanged
```